**`OTEL_LOG_*` variables and beta tracing in Claude Code**

`OTEL_LOG_USER_PROMPTS`, `OTEL_LOG_TOOL_DETAILS`, and `OTEL_LOG_TOOL_CONTENT` began to be honored by Claude Code's beta tracing in version 2.1.101 (April 10, 2026). With that improvement, sensitive attributes on trace spans were no longer emitted unless the user had opted in. The tracing feature that this applied to was in beta.